**What decides a skill's shell commands in auto mode**

Default-mode permission rules, and not the auto mode classifier, became the first authority over certain shell commands in Claude Code on September 14, 2026, with version 2.1.271. A command left undecided by every rule was not simply waved through, since it ran as a reviewed tool call. The commands covered by this auto mode change were the inline `!` shell commands that belong to a skill or a slash command.